# Incident review: live output stopped after a dependency cleanup

**System:** a chat page written for PHP 8.1, the lowest version that the Anthropic PHP SDK supports, streaming Claude API responses. This is an illustrative case.

**What happened.** A cleanup removed Guzzle from the project because no application code referred to it. Requests kept working, but the progress display stayed blank and then filled all at once.

**Code involved.** It had not changed:

```php
use Anthropic\Messages\Model;

$client = new Client();

$stream = $client->messages->createStream(
    maxTokens: 1024,
    messages: [['role' => 'user', 'content' => 'Hello, Claude']],
    model: Model::CLAUDE_OPUS_5_6,
);

foreach ($stream as $event) {
    echo $event->type . PHP_EOL;
}
```

**Cause.** The SDK relies on PSR-18, the PHP standard for HTTP clients, and automatically discovers whichever PSR-18 client is installed. With Guzzle gone, it found another one that buffers responses. `createStream` uses Server-Sent Events (SSE) and needs a client that hands over the body piece by piece. A buffering client makes `foreach` yield every event together when the response completes.

**Fix applied.** The team restored the standard installation, because the SDK sets Guzzle up for streaming automatically when Guzzle is the discovered client:

```bash
composer require "anthropic-ai/sdk" "guzzlehttp/guzzle:^7"
```

**Alternative considered.** The `streamingTransporter` request option accepts a streaming-capable PSR-18 client explicitly:

```php
use Anthropic\RequestOptions;
use GuzzleHttp\Client as GuzzleClient;

$myStreamingClient = new GuzzleClient(['stream' => true]);
$client = new Client(
    requestOptions: RequestOptions::with(streamingTransporter: $myStreamingClient),
);
```